Nothing fails in a gym's workout-planner bot, and no error is logged, but its large coaching manual is never reused between calls: `response.usage.cache_read_input_tokens` prints 0 each time. The TypeScript code builds the prompt like this:

```typescript
system: `Session ${Date.now()}. ${coachingManual}`,
cache_control: { type: "ephemeral" },
```

Prompt caching on the Claude API is a prefix match, so a single changed byte invalidates everything after it. Here the timestamp changes on every call and sits ahead of the manual. A zero read count across requests that ought to share an identical prefix points to such a silent invalidator. The usual suspects are `Date.now()` or a UUID in the system prompt, key ordering that is not deterministic, and a tool set that varies between requests. Sending `system: coachingManual` unchanged removes this one, and the same usage field shows whether reads have begun.